The AWS administrator at a car wash membership company receives a ticket: "Need credentials so Terraform can manage our Claude resources." He creates a fresh identity in the right account, attaches no permissions, and prepares to close the ticket.

That covers half of the requirement. On Claude Platform on AWS (`platform = "aws"`), the Anthropic Terraform provider signs requests with AWS credentials, and those credentials have to meet two conditions. First, they must belong to the account named by `aws_account_id` in the provider block, or the provider stops. Second, they need the permissions set out in the platform's IAM policies, the AWS rules that say which actions an identity may take.

He grants those permissions to the new identity before handing it over. The developer then supplies the credentials through the default AWS credential provider chain, or names their AWS profile in `aws_profile`.